**Checking my OAuth flow without going through Claude every time?**

My MCP server's sign-in is misbehaving, and I'd like to poke at the auth part on its own.

**Answer:** Use the MCP Inspector. It lets you validate the auth flows of an MCP (Model Context Protocol) server outside Claude, and it is described at modelcontextprotocol.io/docs/tools/inspector. Treat it as one part of testing rather than all of it. Claude's OAuth client differs from the generic MCP specification in a few places, and a server built for Claude is tested against the real Claude client. Add your server to Claude as a custom connector by entering its URL so that you also see how it behaves there.